The brand-review skill, found in the marketing plugin of Anthropic's knowledge-work-plugins repository, has a specific recommendation about the word "easy". Its inclusive language guidance says to use "simple" or "straightforward" in its place. The skill gives the reason in a short parenthetical: "what is easy varies by person".